A long-running task in a third-party (3P) Claude Desktop deployment can outlast the access token from the organization's identity provider. Starting on 2026-07-07, such tasks remained signed in past the point where that token expired. Version 1.19367.0 delivered this as support for background agents.